Ask Analytics, which connects Claude to Rystad Energy's analytics library, reports when that library was last synced. The sync date tells users how current the material is. Reporting it is one of the connector's two listed functions, the other being the search for relevant documents by query.